**I assumed the Krea plugin for Claude was only a connection to Krea's API, with nothing else inside. Is that right?**

No, the connection is one part of it. The Krea plugin in the Claude marketplace includes a connector named Krea, which connects to api.krea.ai, and it also includes four skills. The faceless-video skill creates finished multi-scene, narrator-led videos. The krea-generate skill gives model recommendations and prompting guides before a generation. Marketing and paid-social creative belongs to krea-marketing, and krea-motion handles product, brand and marketing motion. In total the listing shows five included items: one connector and four skills.